**Q: We deploy one multi-turn agent on several platforms. Is there a single setting that survives MCP server tool changes everywhere?**

The approach depends on the platform. On Claude Opus 5.6, Claude Sonnet 5.6, Claude Fable 5.2 and Claude Mythos 5.2, a change to a server's tools counts as a history edit, so the next MCP connector (beta) request can return a 400.

- **Claude API and Claude Models on Google Cloud (Anthropic managed):** send beta `mcp-client-2026-09-15` on every request to pin the tool list, and pass assistant messages back unchanged, `mcp_tool_listing` blocks included.
- **Elsewhere:** set `thinking.block_binding.prefix_mismatch_behavior: "drop_block"`. It requires beta `thinking-binding-controls-2026-08-01`, where the platform offers it.

The second option works differently from pinning: it drops the thinking blocks affected by the change.